Comment watching in Claude Code starts after your session publishes an artifact, a live web page hosted on claude.ai. Claude Code then watches that artifact for comments. When you send Claude a comment on the page, it reaches your session right away, and Claude can read the thread and reply without a prompt from you. The session's permission mode decides whether Claude posts on its own, waits for approval, or pauses. This requires Claude Code v2.1.228 or later.